**Accuracy still short after prompt optimization**

Suppose a team building on the Claude API has tested its prompts with standard prompting, refined them carefully, and its prompt evaluations still show accuracy below what the application requires. That is the point at which to consider giving Claude extra reasoning capability. Reaching for it earlier would add token costs and latency before anyone knows that standard prompting isn't enough. The tool meant for this stage is extended thinking, which lets Claude work through a problem before answering.